Putting a picture of a signature or initials onto a PDF page is one of the jobs of Anthropic's PDF Viewer plugin, found in the anthropics/knowledge-work-plugins repository on GitHub. The plugin does this with an image annotation, so the mark is visual only and carries no cryptographic certification. The command for the job is `/pdf-viewer:sign`, whose hint `[path-or-url] [signature-image-path]` lists first a path or URL for the document and then the path to the signature image.